Voice & Tone is one group of style guidelines in the cookbook-audit skill, the notebook review skill of the anthropics/claude-cookbooks repository. It asks Anthropic Cookbooks to be educational and agency-building, professional but approachable, and respectful of the user's intelligence and time. A notebook may address the reader in second person ("you") or in first person plural ("we"), provided that it stays consistent within that notebook.